**When Claude calls `wait`, do I always block until a job finishes?**

Not always. Holding a wait call means leaving it unanswered for a time, and with async tools in the Claude API (on models that support them) two cases call for answering at once. If nothing is running, no result can come, so holding is pointless. If the same response calls another tool too, holding delays that tool's first result, because a single message answers all of a response's calls. Server tool calls and MCP connector calls that have no result count here as well.

In every other case, hold until the earliest of three events: a running call has a result to send, the user writes a message, or the time limit passes.